**An MCP server sent me `ttlMs: -1`. That means "never expires", right?**

No, it means the opposite. In the Model Context Protocol proposal SEP-2549 ("TTL for List Results", created 2026-04-09), `ttlMs` tells a client for how many milliseconds a result such as a `tools/list` response may be considered fresh, and it MUST be >= 0. If the field is present but holds a negative integer, the client SHOULD ignore the value and behave as if it were `0`. The result is then immediately stale, and the client MAY re-fetch it every time it is needed. The SEP has Final status and doesn't reflect later protocol changes, so confirm details in the current MCP specification.